After tracing a slowdown to one bad code change, a backend developer working through a practice incident has to describe the cause in writing. The version history shows who made the change, and he wonders whether that belongs in the report.

Under the team rules in Anthropic's "Ship Your First Managed Agent" workshop sample, it does not. The file `memory-seed/postmortem-conventions.md` sets the fictional e-commerce team's conventions for postmortems, the write-ups produced after an incident. Its first rule reads: "Blameless. Name the commit, never the person." The developer identifies the change by its commit reference, in the form "commit a1b2c3d", where the hash is only an example and the real one takes its place. The author's name and email address both stay out of the postmortem.